# Planning note: which workspace carries a federated workload's Claude API usage?

A translation service authenticates to the Claude API with Workload Identity Federation. It presents a signed JWT, Anthropic checks it against trust rules set up in the Claude Console, and a short-lived access token comes back, bound to a service account (`svac_...`, a non-human identity). The team wants interactive traffic counted in a workspace named Live and overnight traffic in one named Overnight.

**Limits and usage follow the workspace.** Every federated token is scoped to one workspace, and it follows that workspace's rate limits and usage attribution just as an API key does. Splitting the traffic therefore means obtaining tokens scoped to different workspaces.

**Membership comes first.** The service account exists at the organization level and belongs to the organization's default workspace automatically. Live and Overnight are not the default, so it must be added as a member of each. The same requirement would hold for a service account key scoped to the organization.

**Two ways to pick the workspace.** A federation rule (`fdrl_...`) maps matching JWTs to the service account and is enabled for one or more workspaces.

- *One rule per workspace.* A rule enabled only for Live yields tokens scoped to Live, and a second rule does the same for Overnight.
- *One shared rule.* A rule enabled for both workspaces, or for all workspaces, requires the exchange request to set `workspace_id` to one of them.

**How each plan can break.** With the shared rule, an exchange that does not set `workspace_id` to an enabled workspace fails. With either plan, the exchange fails if the service account is not a member of the token's workspace, even when the rule is enabled there.